**Scope of the `region` setting for a customer-owned bucket**

`region`, chosen when you set up customer-owned storage for Enterprise Frontier Safeguards (beta) on Claude Platform, decides where your cloud provider keeps the objects in your bucket. Two locations are unaffected by it: where model inference runs and where Anthropic processes your data. A Google Cloud Storage bucket created in `us-east5`, for example, has its objects stored there, and that value says nothing about where inference happens.